**`InputResponses`**

`InputResponses` is the map of client responses in the Multi Round-Trip Requests (MRTR) pattern of the Model Context Protocol (MCP) 2026-07-28 specification. Its keys correspond to the keys in `InputRequests`, the map in which the server listed what it needed. Each value is the client's result for that request, such as `ElicitResult`, `CreateMessageResult` or `ListRootsResult`.

```json
{
  "github_login": {
    "action": "accept",
    "content": {
      "name": "octocat"
    }
  },
  "capital_of_france": {
    "role": "assistant",
    "content": {
      "type": "text",
      "text": "The capital of France is Paris."
    },
    "model": "claude-3-sonnet-20240307",
    "stopReason": "endTurn"
  }
}
```